Tomás built a lookup table that maps each stored credential to the vault holding it, so that his notifications could say where a change happened. Keeping that table current has become a chore of its own.

For this purpose the table is unnecessary. In the Claude API's beta webhooks, every `vault_credential.*` event (`created`, `archived`, `deleted` and `refresh_failed`) carries two resource IDs in its `data`. The `vault_credential_id` field identifies the credential that triggered the event, and `vault_id` identifies the vault that owns that credential. The data also includes `organization_id`, `workspace_id` and `id`.

```json
{
  "type": "vault_credential.deleted",
  "organization_id": "<organization ID>",
  "vault_credential_id": "<credential ID>",
  "vault_id": "<owning vault ID>",
  "workspace_id": "<workspace ID>",
  "id": "<credential ID>"
}
```

The `id` inside `data` is deprecated. It names the resource in the prefix of `type`, here the credential, so Tomás reads `vault_credential_id` instead.